**We alert on poll age for our Claude Code self-hosted runners, but a new runner that never managed to poll didn't trigger anything. Why not?**

A runner that has never polled successfully has no age to report. On runners in Claude Code self-hosted environments (public beta on Team and Enterprise plans), both `last_poll_at` and `last_poll_age_ms` in the `/healthz` body stay `null` until the first poll succeeds.

Cover that gap with a second alert on the Prometheus metric `claude_code_self_hosted_runner_poll_errors_total`, which the runner serves at `GET /metrics`. It counts poll failures by `error_kind`, and all five of its series exist from process start, so an alert on `rate(...[5m]) > 0` catches polls that fail from the beginning.